**Decision guide: pause or archive a scheduled deployment?**

Claude Managed Agents (beta, `managed-agents-2026-04-01`) offers two ways to stop a scheduled deployment, the resource that creates agent sessions on a cron schedule. The deciding question is whether you might want it back.

**Choose pause when the stop may be temporary.** `POST /v1/deployments/{deployment_id}/pause` (SDK: `client.beta.deployments.pause(id)`) suppresses scheduled triggers from then on and records `paused_reason: {"type": "manual"}`. It does not interrupt sessions in progress, and you can still start manual runs. To resume, send `POST /v1/deployments/{deployment_id}/unpause` (SDK: `client.beta.deployments.unpause(id)`). The pause reason is cleared and firing restarts with the next scheduled time. Nothing is backfilled, so a nightly job paused for three nights does not run three times on its return.

**Choose archive only when the deployment is finished for good.** `POST /v1/deployments/{deployment_id}/archive` (SDK: `client.beta.deployments.archive(id)`) is terminal. The schedule ends and the deployment accepts no more modifications.

**Check what retiring the agent will do.** A deployment can end up archived without anyone calling its archive endpoint:

| Action on the agent | When the deployment is archived |
|---|---|
| Archive the agent | Automatically, in the same operation |
| Delete the agent | At the next scheduled trigger, which finds the agent missing |

Neither path writes a deployment run record, and neither creates another session. A search of failed runs will therefore show no entry for this event. If the goal is only to silence a schedule for a while, leave the agent alone and pause the deployment.